Repair comes before re-enabling when a Claude API span export has been disabled, for instance after its OTLP endpoint sent a redirect. Once the underlying problem is solved, a test confirms it and export can be turned on again. A leftover **Failing** state with the old error can linger until another delivery occurs. The controls for this are **Send test** and **Enable**, reached by clicking the destination at platform.claude.com/settings/opentelemetry while the **Workspace** filter is set to **All**.